**Q: The errors in Claude for PowerPoint are too generic to debug. I assume I need server log access to see what our gateway actually returned?**

Not for a first look, because the add-in already holds that text. In the Claude for M365 add-ins connected through an LLM gateway or a cloud provider such as Amazon Bedrock, Vertex AI, or Microsoft Foundry, select Copy error details, or the copy icon, next to the error. In the copied text, find `Raw error`: what appears under it is the gateway's or provider's own message. This works for a 400 ("Something went wrong with your request") and for a 401 authentication failure, for example. When a 400 still isn't clear from that message, the gateway or provider logs have more.